`x-api-key:` is the wrong header for a Claude API OAuth token. These tokens travel in `Authorization: Bearer`. Moving a raw curl or httpx script from an API key to OAuth therefore means changing the header itself, and dropping the token in where the key used to be is not enough. With the `ant` CLI supplying the token, the curl argument looks like this:

```sh
-H "Authorization: Bearer $(ant auth print-credentials --access-token)"
```